**`next(...)` over `response.content` (Python)**

`next((block.text for block in response.content if block.type == "text"), "")` extracts text from a Claude Messages API response in Python. The generator keeps only content blocks whose `type` is `"text"`, and `next` takes the first one it yields. The second argument, `""`, is the fallback value returned when the response contains no text block. Any later text blocks are not included.

```python
text = next((block.text for block in response.content if block.type == "text"), "")
```